**I've gone back and forth with an AI on my research question many times and keep ending up in the same place. What should I try?**

Take some time to reflect on your goals, and make sure they are the right ones. That is the key takeaway of the lesson "Set a clear goal for you and for the AI" in the Claude Academy course AI Fluency for Scientists (beta), and it is aimed at exactly this feeling of going around in circles with AI. The lesson distinguishes two goals that you can review: your own goal, such as improving the quality of your work, and your goal for the AI, such as producing a step-by-step plan or a list of experiments.